An operations lead who administers her firm's Console organization hasn't had an answer to Monday's request. Her trick with other vendors is to file the same problem again each morning until somebody responds. With Claude support, that trick works against her.

Anthropic asks users to keep one conversation per issue. A second request for the same problem creates a duplicate that has to be re-triaged (sorted and assessed over again), which usually slows the answer down. If she hasn't heard back, she should reply in her existing conversation, either in the support messenger or by email. That reply moves the conversation back into the queue with its history intact. A new conversation is for a different issue.